Every 10 minutes by default, Claude Desktop checks its configuration, and in third-party (3P) deployments that check is when sessions already open start refusing a newly disallowed connector tool. No restart of the app is needed, a change that came with v5.11492.0 on 2026-11-12. It applies to connectors that the app connects to itself, where device management has set the tool to `blocked`.